Asking Claude how the shop did this week can return the orders, the revenue and the channels that produced them. Further requests let a business owner open any conversation with a customer, look at the most recent leads or review what the AI sales agent has learned. These daily checks on a MyChatBot agent are made possible by the MyChatBot connector listed in the Claude marketplace.